**We're building a marketplace for MCP servers on top of the MCP Registry's data. Can we layer on our own vetting and ratings, or do we have to show everything as is?**

You can add your own layer. A marketplace like yours is what the MCP Registry (currently in preview) calls a downstream aggregator: a service that pulls Model Context Protocol (MCP) server metadata through the registry's API. Aggregators and marketplaces can implement additional security checks, ratings or curation for the servers they present. The registry's metadata is deliberately unopinionated, and aggregators are one of the two parties to which it delegates security scanning. The other party is the underlying package registries, such as npm, PyPI and Docker Hub.